**`gcloud auth application-default print-access-token` for Create a Memory**

`gcloud auth application-default print-access-token` is the gcloud CLI command that supplies the credential in Anthropic's example of calling Create a Memory, a beta Claude API endpoint, on Google Cloud (Anthropic managed). The shell substitutes the Google access token it prints into the `Authorization` header:

```bash
-H "Authorization: Bearer $(gcloud auth application-default print-access-token)"
```

In the direct Claude API example for the same endpoint, the bearer value is `$ANTHROPIC_API_KEY`. The Google Cloud example does not use that API key.